Lost history is one explanation for ``unexpected `tool_use_id` found in `tool_result` blocks``, a 400 error from the Claude Messages API. The messages that contained an async tool call are no longer in the request, for example after trimming or after dropping the messages before a `compaction` block. Restore them from your own copy, making sure that both the call and its results return. If no copy exists, remove every result of that call. Claude doesn't receive the removed output, though a later tool call can return it.